Priya builds internal tools at a logistics company whose infrastructure runs on Google Cloud. Her manager wants her to start using Claude, and she has been piecing together blog posts without any sense of order. She wants one structured path from a first request to more advanced systems.

Claude Academy offers a course that fits: "Claude with Google Cloud's Vertex AI". Its modules run in this order:

1. Accessing Claude with the API
2. Prompt evaluation
3. Prompt engineering techniques
4. Tool use with Claude
5. Retrieval Augmented Generation
6. Features of Claude
7. Model Context Protocol
8. Agents and workflows

A final assessment follows the eighth module. Priya can find the course among the courses on Claude Academy and begin with the first module, which includes Vertex AI setup.